A clinical informaticist is reviewing a developer's model for a patient's problem list. The developer used a single field and put both "resolved" and "confirmed" among its options, which looks wrong to him.

The fhir-developer-skill in Anthropic's anthropics/healthcare repository shows that the FHIR Condition resource has two separate fields, each with its own value set, meaning its own list of allowed values. Condition.clinicalStatus takes:

`active | recurrence | relapse | inactive | remission | resolved`

Condition.verificationStatus takes:

`unconfirmed | provisional | differential | confirmed | refuted | entered-in-error`

Each list has six values, and none appears in both. `resolved` belongs to `clinicalStatus` and `confirmed` to `verificationStatus`, so the model needs two fields. Putting `confirmed` into `clinicalStatus` would be an invalid enum value, which the skill says must return `422 Unprocessable Entity`.